# Field guide: the struct fields behind Managed Agents files and resources (Go)

Claude Managed Agents is reached through the `client.Beta` namespace of the Anthropic Go SDK (`github.com/anthropics/anthropic-sdk-go/v2`). A session is a run of an existing agent in an environment. A resource is something attached to a session, such as an uploaded file. A handful of fields carry most of the meaning when working with either.

**`ScopeID` and `Betas`** (on `anthropic.BetaFileListParams`). Together they narrow a file listing to one session. `ScopeID` receives the session ID, and `Betas` receives the managed-agents beta constant:

```go
files := client.Beta.Files.ListAutoPaging(ctx, anthropic.BetaFileListParams{
    ScopeID: anthropic.String(session.ID),
    Betas:   []anthropic.AnthropicBeta{anthropic.AnthropicBetaManagedAgents2026_04_01},
})
```

**`Downloadable`** (on a listed file). When it is false, a download attempt fails with a 400, so the file should be skipped. The fetch itself lives outside the `Beta` namespace: `client.Files.Download(ctx, f.ID, anthropic.FileDownloadParams{})`.

**`Filename`** (on a listed file). The agent or the uploader chose this value, not your program. Print it for humans with `fmt.Printf("%s %q\n", f.ID, f.Filename)`, and name the local copy after `f.ID`, as in `filepath.Join(outDir, f.ID)`.

**`ID` and `Type`** (on a resource entry). `client.Beta.Sessions.Resources.List(ctx, session.ID, anthropic.BetaSessionResourceListParams{})` returns a result whose `Data` entries expose both, one entry per resource on the session.

**`resource.ID`** (on the value from `client.Beta.Sessions.Resources.Add`). An attachment has an identity of its own, prefixed `sesrsc_`, for example `sesrsc_01ABC...`. It is the positional argument when detaching.

**`SessionID`** (on `anthropic.BetaSessionResourceDeleteParams`). The detach call moves the session ID into the params struct:

```go
_, err = client.Beta.Sessions.Resources.Delete(ctx, resource.ID, anthropic.BetaSessionResourceDeleteParams{
    SessionID: session.ID,
})
```